While reviewing a teammate's pull request, Kenji finds a long list of Zoom permission strings and wants to sort the ones for the mailbox features from the ones for ticketing and recorded video. The first segment of each string tells him.

In the granular scopes reference of the Zoom plugin for Claude, in Anthropic's knowledge-work-plugins repository, granular OAuth scopes (per-endpoint permissions) for the Zoom Mail API begin with `email:`. The scopes for Zoom Events Tickets and Video On-Demand begin with `zoom_events:`.

```
email:read:draft
email:write:send_msg
zoom_events:read:ticket
zoom_events:write:vod_channel
```

The first two lines belong to Zoom Mail: getting a specified draft and sending out an email. The last two belong to Zoom Events: getting a ticket and creating a Video On-Demand channel. Kenji should search for `email:` when he wants the Zoom Mail entries, since that is the prefix the reference uses for them.